SPIFFE, the CNCF standard for issuing identity to workloads, is one identity source for Workload Identity Federation (WIF) on the Claude API, but WIF does not require it. WIF authenticates workloads with short-lived identity tokens from the developer's own identity provider, and that provider can be something other than a SPIFFE implementation. Okta service applications are supported as a source. So are self-managed Kubernetes clusters, which contribute their projected service account tokens.